**Questions and answers about Netlify Enterprise for Claude users**

*Does an app generated by Claude need separate backend infrastructure on Netlify Enterprise?*
The product's Claude Marketplace listing says that backend capabilities can be added without infrastructure. A backend is the server-side part of an app. Five capabilities come built in: serverless functions, edge functions, forms, identity and data storage. The listing's claim is that, because of these, Claude-generated apps work end to end on day one.

*Which code hosts does it connect to?*
GitHub and GitLab are the two that the listing names.

*What other systems does it integrate with?*
The listing mentions major CMS (content management system), commerce and data platforms. It also lists the Netlify MCP server, where MCP is the Model Context Protocol for connecting a model to external tools.

*What are those integrations for?*
Their stated purpose is to let Claude do three things with sites: build them, deploy them and manage them. The listing says that this happens inside a team's existing workflows, using tools that the team already has.

*How is Netlify Enterprise purchased?*
It is bought through the Claude Marketplace.

*Can an Anthropic commitment count toward it?*
Yes, provided that the organization already has one. The listing states: "If you have an existing Anthropic commitment, you can apply it here."